**Q: I've been treating an MCP tool's `content` as a plain string in my Ruby client. A colleague says that's wrong. Is it?**

Your colleague is right: a Model Context Protocol (MCP) tool result's `content` is a list of block types. The Ruby MCP client tutorial therefore forwards only the text ones to Claude. With `result` being the return value of `call_tool`:

```ruby
tool_result_content = result.dig("result", "content")
result_text = if tool_result_content.is_a?(Array)
  tool_result_content.filter_map { |content_item| content_item["text"] }.join("\n")
else
  tool_result_content.to_s
end
```

`filter_map` keeps each item's `"text"` value and drops items that have none, and the pieces are joined with newlines. When the content is not an array, the code falls back to `to_s`.